**`ToolError` compared with other exceptions**

`ToolError`, raised by a driver member or by the SDK, gives Claude an error result containing its message, and the run continues. The beta browser toolset handles the remaining cases differently:

| Exception | Claude reads | The run |
| --- | --- | --- |
| `ToolsetUsageError` | Nothing | Stops |
| Any other exception | `ClassName: message` in Python, `Error: message` in TypeScript, as an error result | Continues |

A member is a browser action implemented by your driver, the subclass that operates the browser.